**`"X-Api-Key": null` in TypeScript: accepted in v0, not in v1**

`"X-Api-Key": null` in `defaultHeaders` was one of two ways to tell v0 of the Anthropic TypeScript SDK that the client holds no credential because a proxy adds it. The other way was `Authorization: null`. Version 1, which uses Claude API version `2026-10-21`, accepts only the second form.

```typescript
// v0 only
new Anthropic({ defaultHeaders: { "X-Api-Key": null } });

// v0 and v1
new Anthropic({ defaultHeaders: { Authorization: null } });
```